To cut a long job short, the developer of a patent-search tool loops over every worker thread and sends each an interrupt. Nothing stops. The job is a workflow run in Claude Managed Agents (beta), meaning the agent wrote a dynamic workflow and started it, and the workers are that run's threads.

A `user.interrupt` whose `session_thread_id` names one of a run's threads stops nothing. Sent without a `session_thread_id`, or naming the primary thread where the session's main agent works, the interrupt stops the agent's turn, but every run remains open. In fact, no event that a client sends ends a run.

The loop can be deleted. A single interrupt covers the agent's current turn. For the runs, the tool sends a `user.message` asking the agent to stop its runs, and a run stopped that way ends with `result.type: "stopped"`.